**A $20 run needs four digits**

To stop an agent run from spending far beyond your estimate, cap it near the expected cost. Claude Managed Agents (beta) counts that cap in cents, so a run expected to cost $20 gets an amount of "2000", and "500" would limit it to $5. The setting is `budget` (`Budget` in C# and Go), and it belongs on deployments as well as on sessions.